A finance director has ten minutes before a call with a logistics provider. The contract that Claude marked up for her has edits spread across many pages, and scrolling between them makes it hard to remember which ones are worth a fight.

She can continue the conversation and ask Claude for a comparison table, which shows all of the proposed changes in one view. The prompt is:

```text
Create a comparison table showing their original terms, our requested changes, and business impact for each item. Organize by priority so I know what to push hardest on and where we can be flexible.
```

For each item, the table sets out what the provider originally wrote, what her company is asking for, and the business impact. Because it is organized by priority, she can see where to push hardest and where she can give ground.